**Q: My test runs dump hundreds of lines into Claude Code. How do I quiet them down?**

Command output stays in the conversation and is re-sent on later turns, so trimming it helps. Lydia Hallie's article "Maximizing the value of your Claude Code sessions" notes that Claude will often handle this for you with flags and `tail`. If you would rather not leave it to Claude, the docs include a small hook that rewrites noisy commands before they run so only the lines that matter come back. The article also recommends putting the two or three commands you run all day in CLAUDE.md, quiet flags included. For running a single test file, its example is:

```
npx vitest run <file> --reporter=dot
```